**Q: How do I switch on auto-resume in TypeScript? I was going to wrap it inside my logging middleware.**

Don't wrap it. In the Anthropic TypeScript SDK, `betaAutoResumeMiddleware`, the beta helper that resumes turns that stop early, should go straight into the client's `middleware` array:

```ts
import Anthropic, { betaAutoResumeMiddleware } from '@anthropic-ai/sdk';

const client = new Anthropic({ middleware: [betaAutoResumeMiddleware({ maxResumes: 3 })] });
```

Here `maxResumes: 3` sets the resume limit. Nesting the middleware inside another one breaks two things. Message threads, the beta feature that keeps a conversation on the server, will not resume their turns. Tool runners will also ignore the limits you configured.